Claude for Excel currently falls outside zero data retention (ZDR, meaning Anthropic's Legacy ZDR arrangement). Under ZDR, customer prompts and responses are not stored at rest after the API response is returned, except where needed to comply with law or combat misuse. Because Claude for Excel is not ZDR eligible at present, that commitment does not extend to it, even for an organization that has ZDR for the Claude API.